**The `default` and `slack_default` settings levels**

`default` and `slack_default` are two of the six settings levels under `sources.enabled`, `sources.environment_id` and `sources.guest_policy` in `anthropic_beta_claude_tag_slack_channel`, the Anthropic Terraform provider's (public beta) resource for a Claude Tag Slack channel. Both are nested objects with no documented attributes. They differ in this from `slack_channel`, `slack_grid_channel`, `slack_parent_channel` and `slack_workspace`, each of which carries identifiers.

```text
sources.enabled.default
sources.enabled.slack_default
```